The string `global.anthropic.claude-fable-5-1` is a model ID for Amazon Bedrock (bedrock-runtime), and `anthropic.claude-fable-5-1` is one for Amazon Bedrock. The unprefixed `claude-fable-5-1` works on five platforms: the Claude API, Claude Platform on AWS, Microsoft Foundry, and both the Google managed and Anthropic managed versions of Claude Models on Google Cloud. Claude Platform on AWS therefore takes the plain form and not a Bedrock-style prefix. All three strings identify the same model, Claude Fable 5.1.